A manager at a design agency sends Kwame a message: "Please remove the Claude project called Spring Campaign." Kwame has the project's name and a script, and he wonders what to put in the URL to point at the right one.

The Delete project endpoint of Anthropic's Compliance API identifies its target through a single path parameter, `project_id`, which is a string. The value is the project ID in the form that the list endpoint returns it, for example `claude_proj_abc123`. Kwame gets the ID of Spring Campaign from the list endpoint and places it at the end of the path:

```
DELETE /v1/compliance/apps/projects/claude_proj_abc123
```

He double-checks the ID before sending, because the endpoint hard-deletes the project along with its documents and files. The project also needs to have no attached chats, or the response is a 409.